**Q: Can the MCP Interceptors Working Group change the spec on its own once its members agree?**

Agreement inside the group is not enough for a spec change. Working group (WG) consensus alone settles technical design that stays within the group's scope. An additive change to the Model Context Protocol (MCP) specification needs WG consensus followed by Core Maintainer approval. A breaking or fundamental change needs both of those plus wider review. Expanding the group's scope requires Core Maintainer approval as well. The WG Leads act autonomously on a different set of matters: meeting logistics and scheduling, proposal prioritization within the group, and triage and closure of in-scope SEPs (specification proposals), the last with a documented rationale.